**Decision guide: starting a tres-recon-gaps session**

The tres-recon-gaps skill queries, displays and resolves reconciliation gaps, the differences between ledger and on-chain balances. It belongs to the official TRES Finance plugin for Claude Code, found in the anthropics/claude-plugins-community repository, a plugin for blockchain accounting workflows, ledger management and transaction analysis. Four questions decide whether the skill applies and what it covers.

**Is the connector in place?** The TRES Finance MCP connector is a requirement of the skill.

**Did the user explicitly ask to view or close gaps?**
- Yes, as in "view gaps for today" or "fix the gaps for USDC and BTC": the skill should trigger.
- No, the request is a general balance query, transaction history or ledger browsing: the skill should not trigger.

**Did the user state a date?** Claude must answer this before any data is fetched, because the `endDate` parameter ties TRES Finance reconciliation queries to a specific date.
- A date was stated: Claude uses it.
- No date was mentioned: Claude takes today's date and informs the user of that assumption.

In both cases the date is written as ISO `YYYY-MM-DD`.

**Did the user name assets?**
- Assets were named: Claude fetches the gaps first, then retains only the rows where `asset.symbol` matches one of the requested symbols in a case-insensitive comparison.
- None were named: Claude fetches and displays all gaps.

A request of "fix the gaps for USDC and BTC" therefore triggers the skill, defaults to today's date with a notice to the user, and limits the display to USDC and BTC rows.